**How to change the GitHub repositories a Claude Tag Bundle grants access to**

In Claude Tag, a Bundle grants Claude either write access or read-only access to GitHub repositories, and each level has its own list. The Update Bundle Repositories endpoint, part of the Claude API's beta organization endpoints, replaces those repositories:

```
POST /v1/organizations/claude_tag/bundles/{bundle_id}/repositories
```

1. **Find out where the Bundle is managed.** Some Bundles are managed in claude.ai. Updating one of those through this endpoint returns 400.

2. **Decide which lists to send.** Any list that the request leaves out stays unchanged. A change that concerns only read-only access can therefore omit the write list, and the reverse also holds.

3. **Clear a list deliberately.** Sending null or an empty list clears that list. Omitting a list and sending it empty have different results: the first keeps its contents and the second removes them.

4. **Check new entries.** An entry that the list does not already hold must be available to the organization.

5. **Send both lists for a move.** When a repository is to go from read-only access to write access, or from write access to read-only access, the request must include the write list and the read-only list together.